**From a point on the resized image to a point on the upload**

Suppose the Claude API downscaled a 1920x1080 screenshot to 1456x819, as happens on the standard tier (models other than Claude 4.7 and later), and returned the point (728, 273). After limiting each value to the resized bounds, multiply by the original dimension and divide by the resized one to get (960, 360). This clamp-and-scale step is rescaling. Assuming another tier's limits produces no error and moves every result, so take them from the model actually called. The Python version:

```python
x, y = 728, 273
x = min(max(x, 0), 1456)
y = min(max(y, 0), 819)
x_original = x * 1920 / 1456  # 960.0
y_original = y * 1080 / 819   # 360.0
```